An operations lead at a retailer, Haruto, provisions fresh machines that run `claude -p` jobs right away. The jobs depend on an MCP server the company provides, and he has been padding his scripts with retries because some first runs ended without it.

The delivery route matters here. When `managedMcpServers` (Claude Code v2.1.259 or later) comes through server-managed settings, two timing effects exist. A machine with cached settings waits for confirmation and goes without the servers if confirmation fails, and a first-launch `claude -p` run can finish before the settings arrive.

With gateway sign-in, Claude Code loads the policy before the session starts, so neither effect delays or skips the provided servers. A Claude apps gateway policy is one of the managed settings sources that can carry `managedMcpServers`, so Haruto can list the server there and have the machines use gateway sign-in.